**Debugging raw server-sent events from Claude with citations on. What order should I expect for a single block, start to finish?**

An example Claude API stream with one cited block runs in this order:

1. `message_start`
2. `content_block_start` with `index` 0
3. `content_block_delta` with `index` 0 and a `text_delta` ("According to...")
4. `content_block_delta` with `index` 0 and a `citations_delta` holding one citation
5. `content_block_stop` with `index` 0
6. `message_stop`

The message events form the outer frame, and the block's start and stop events sit inside it. In this example the citation arrives after the text but before the block closes. Both deltas share the event name and the `index` value, so `delta.type` is what tells the text from the citation.